**Rebuilding a refresh call from scratch**

Between workout sets, users of a fitness-coaching app leave the chat idle. The developer wrote a background call to keep the conversation cheap to resume, but it regenerates the system prompt, leaves streaming on and sends a reduced set of headers.

The Claude API's tool for this is a keep-alive, or pre-warming, request that refreshes the 5-minute prompt cache. Build it by replaying the previous request, not by constructing a new one:

1. Set `max_tokens` to 0.
2. Drop `stream` if it was set, because a `max_tokens: 0` request cannot stream.
3. Leave the prefix unchanged byte for byte.
4. Send the same headers as the original request.

The last step includes `anthropic-beta`. If the original request carried that header and the replay omits it, the beta-gated fields in the replayed body are rejected.